Keeping queries within a user's territory boundaries, making outreach and briefings personal, and inferring how to frame outputs from the user's Persona (a Common Room label such as AE, SDR, CSM or Manager) all draw on information about the signed-in Common Room user. These are the three uses that the partner-built Common Room plugin sets out for Claude in its guide to the `Me` object, which holds that user's profile and segments.